**Vault limits: count and key uniqueness**

A vault in Claude Managed Agents (beta) stores at most 20 credentials, and each active one needs a key that no other active credential in that vault shares. For MCP credentials the key is `mcp_server_url`; for environment-variable credentials it is `secret_name`. A duplicate returns a 409. With the credential below active, a second `NOTION_API_KEY` in the same vault is refused:

```json
{
  "display_name": "Notion API key for sandbox",
  "auth": {
    "type": "environment_variable",
    "secret_name": "NOTION_API_KEY",
    "secret_value": "ntn_your-secret-here",
    "networking": {
      "type": "limited",
      "allowed_hosts": ["api.notion.com"]
    }
  }
}
```